Getting through a lot of information, coming up with ideas, writing text or code, learning a subject, handling a difficult situation and cutting down on busywork are all tasks that Anthropic says its AI assistant can help with. That assistant is Claude. On claude.com, Anthropic ties the busywork point to a purpose, which is freeing users to focus on what matters most, and it describes the help with hard situations as coaching.